An insurance startup receives claim photos from a partner's intake system that it cannot change. The developer asks Claude for boxes around damaged areas, but the boxes land in the wrong places on the stored photos.

Claude returns pixel positions in the image it processed, which is the upload after resizing to fit the model's limits. Resizing before upload is the most reliable fix. When that is impossible, rescale the coordinates afterward. First compute the size Claude processed with the Python helper below. Then divide each coordinate by that size to get normalized values, and multiply by the original dimensions to place the box on the photo.

```python
import math

def resized_size(width, height, max_edge=1568, max_tokens=1568):
    # Standard tier defaults; high-resolution tier: 2576 and 4784
    def fits(w, h):
        return (
            math.ceil(w / 28) * 28 <= max_edge
            and math.ceil(h / 28) * 28 <= max_edge
            and math.ceil(w / 28) * math.ceil(h / 28) <= max_tokens
        )

    if fits(width, height):
        return (width, height)
    if height > width:
        resized_h, resized_w = resized_size(height, width, max_edge, max_tokens)
        return (resized_w, resized_h)
    aspect_ratio = width / height
    lo, hi = 1, width
    while lo + 1 < hi:
        mid = (lo + hi) // 2
        if fits(mid, max(round(mid / aspect_ratio), 1)):
            lo = mid
        else:
            hi = mid
    return (lo, max(round(lo / aspect_ratio), 1))
```